**Finishing `ANTHROPIC_MODEL` setup for Claude Code**

`ANTHROPIC_MODEL` setup has two steps left once the variable is in your shell config file (`~/.zshrc` or `~/.bashrc`) and you have run `source` on that file. First, close the terminal completely and reopen it. Second, start Claude Code in the fresh terminal session with `claude`. From then on, the model named in the variable is the default for all future Claude Code terminal sessions.

```bash
claude
```